**Decision Guide: Matching Harvey to a Legal Team's Work**

Harvey is a legal AI platform powered by Claude and offered on the Claude Marketplace. These questions compare a team's needs with what Harvey's listing claims.

**Does the team's work fall in the areas Harvey names?** The listing says that global law firms and Fortune 500 enterprises use Harvey for contract analysis, due diligence, compliance, and litigation. It describes the product as "the operating system for legal and professional services."

**Is the need to prepare for a negotiation on one agreement?** Contract review is the matching feature. Harvey runs any agreement against the firm's playbook, meaning its standard negotiating positions, and returns a redline, or marked-up agreement, in minutes. The stated benefit is that lawyers know what to push on before negotiations begin.

**Is the need a task with several stages?** Workflow automation is the better match. Users set up agents to carry out multi-step tasks such as due diligence reports, disclosure reviews, and regulatory filings. Judgment calls stay with the legal team, and Harvey handles the rest.

**Who stands behind these descriptions?** The listing's notice makes providers responsible for their product descriptions and product content. Anthropic does not warrant that provider content is accurate, complete, or error-free.

**Which terms apply?** Purchasing, deploying, accessing, or using Harvey means agreeing to comply with the provider's terms of service, along with the terms of any applicable open source software licenses bundled with the product.